**Type checker rejects my wait tool entry**

*I added this to `tools` and the SDK's types complain. Did I get the shape wrong?*

```json
{ "type": "wait_20261101", "name": "wait" }
```

The shape is right for async tools on the Claude Messages API, so the likely cause is an older SDK that lacks the types. Use the latest version of the SDK: it has the types for the wait tool and for the `status` field of a `tool_result` block, which you set to `"running"` to leave a call open. Async tools need no beta header of their own. If a coding assistant is doing the work and finds the types missing, it should ask you before it upgrades the SDK. The model must be Claude Opus 4.8 or newer.